**Should the Terraform lock file go into version control for an Anthropic project?** *A teammate wants it in our ignore list because it's generated. We use the `anthropics/anthropic` provider.*

Commit it. The Anthropic Terraform provider, which manages Claude Platform resources as code, is in beta. While that beta lasts, both the resource types and the arguments that they accept can change, so the shape of a block such as `anthropic_beta_agent` or `anthropic_beta_environment` isn't fixed yet. A committed lock file puts the timing in your team's hands: you choose when to adopt those changes. Take the file out of the ignore list and check it in next to your configuration.